At a garden centre, a PHP plant-care advisor answers shoppers' questions with Claude. Its developer has two tracing wishes: record content for everything this advisor sends, and label each request with the shopper's chat. She assumed both went into one config array and could not see how a label that changes per chat would fit there.

The Anthropic PHP SDK accepts OpenTelemetry settings in two places. Settings for a whole client go in the `openTelemetry` named argument of `new Client(...)`. Settings for a single call go under the `openTelemetry` key inside `requestOptions`.

```php
$client = new Client(
    openTelemetry: ['traces' => ['contentMode' => 'content']],
);

$message = $client->messages->create(
    maxTokens: 1024,
    messages: [['role' => 'user', 'content' => 'Why are my fern leaves brown?']],
    model: 'claude-opus-5-6',
    requestOptions: ['openTelemetry' => ['conversationId' => 'conv_42']],
);
```

Content recording is set once at construction, and the chat label travels with each request.